Three months is the build time given for an AI-native product that processes billions of data points and was made with Claude Managed Agents and Claude Code. The figure is one of the headline results in a customer Q&A published by Anthropic. The builder was Pendo, the North American software company that provides product analytics and AI tools for understanding user behavior.